**Why a Viewer may be able to upload files to a Claude artifact**

On Team and Enterprise plans, a colleague you added with only Viewer or Commenter access can sometimes still upload files. This happens when two things are true together: the artifact lets Contributors (people who can change its data) upload files, and its access is set to "Anyone with the link." Under those conditions, nearly any signed-in organization member holding the link can upload. Outsiders are excluded both from uploading as Contributors and from opening Contributor-uploaded files.